**A note only you can see after asking Claude to fork a thread**

You ask Claude in Slack to continue a thread elsewhere, and the only response is a note visible to you alone, with neither the original channel nor the destination channel receiving a post. That outcome means the fork could not be set up. It is how Claude Tag handles a failed `!fork` command. Conditions worth checking are that both the thread's channel and the destination are public, and that you and Claude are members of the destination.